The monthly bill for a chemistry reference chatbot is driven by a few questions on which the agent runs far longer than usual. Telling the agent about time targets that tail. The two changes are a time-matters sentence at the end of the task and an elapsed-time clock, such as `[elapsed 252s]`, added before every request.

On Humanity's Last Exam (HLE), a benchmark of expert questions with exact answers, Anthropic tested both on a single Claude Opus 5.5 agent. Average time fell 43% and average cost 37%. The typical question improved much less, by 14% in time and 9% in cost. The gap exists because the changes cut a few very long questions short.

A team, meaning a lead agent able to start same-model helpers, barely moved: its typical-question time changed by 3% or less, and its score didn't change clearly.